**New Claude API latency settings are live. Our dashboard's average looks better. Good enough as a check?**

Only the figure the search optimized answers that question. A measured latency search, in which many changes are weighed on an eval, reports seconds at one chosen percentile, and the results handed over were compared on that figure.

After cutover, open the production timing logs and read them at that same percentile. An average is a different statistic from the one your results were compared on, so it isn't the check called for. This look at production logs is the follow-up step once the chosen result is serving real traffic.